**The JSON-RPC `id` in an MRTR retry**

The JSON-RPC `id` MUST be different between an initial request and its retry in the Multi Round-Trip Requests (MRTR) pattern of the MCP 2026-07-28 specification. MRTR is the flow in which a server answers with an `InputRequiredResult` and the client resends the request with the needed input. The two are independent requests. A `tools/call` first sent with id 1 could be retried with id 2, and the final result then carries id 2.